Flight logs from a drone survey company arrive as JSON through a custom Go reader that only implements `Read`. When the developer passes it to `client.Files.Upload()` on the Claude API, the upload goes out with no name and a generic binary type.

Those are the Anthropic Go SDK's defaults for multipart uploads, where the file parameter is an `io.Reader`. The file name is empty unless the reader has a `Filename()` or `Name()` method. The content type is `application/octet-stream` unless the reader has a `ContentType()` method.

Adding those methods to the reader would work, but the `anthropic.File()` helper sets both values in one call. Its arguments are the reader, the file name and the content type, in that order.

```go
fileMetadata, err := client.Files.Upload(context.TODO(), anthropic.FileUploadParams{
	File: anthropic.File(logReader, "flight-log.json", "application/json"),
})
if err != nil {
	panic(err)
}
fmt.Println(fileMetadata.ID)
```